**Deploying a directory marketplace of Claude Code mods**

A directory marketplace is a folder on each user's machine, such as `/opt/acme/claude-plugins`, that holds an organization's mods (plugins that run code inside Claude Code). Have device management copy it to the same path on every machine. Make the directory, and every directory above it, writable only by an administrator, as the managed settings file is, since anyone who can write there can rewrite the mod. Managed settings delivered from the claude.ai admin console can carry the keys that point at the directory, but they can't put it on a machine.